A web designer asks Claude, with the partner-built Zoom plugin installed, to help him build a browser page that grabs a meeting's live audio directly and analyzes it there, with no server. The technology for live Zoom media is Realtime Media Streams (RTMS), and his plan conflicts with how the plugin's `zoom-rtms` skill positions it. The skill tells Claude to treat RTMS as a backend service for receiving and processing media streams, and it states: "Do not model RTMS as a frontend-only SDK."

In the skill's model the backend has three jobs. It ingests audio, video, screen share, chat and transcript; it runs AI or analytics; and it persists or forwards the data. The designer's audio analysis therefore belongs on a server. His browser page can remain as an optional dashboard that consumes the processed results from that backend.